A team that wants to know how much its monthly API credits amount to, or when they expire, has to look outside the Claude Team plan's invoices. API usage is never billed to the Claude plan. Both the amount and the expiry date of every credit are listed in the linked Console organization, on the Settings > Billing page of the Claude Console.